Claude Managed Agents is a suite of composable APIs from Anthropic. Anthropic describes its purpose as building and deploying production-grade agents at scale. Three pieces of the work are handled for the customer: secure sandboxing (a sandbox being the isolated environment where an agent's work happens), authentication, and tool execution.